**Q: How do I see what Claude Code has changed without leaving the chat?**

Toggle the `/diff` command while Claude Code is in fullscreen mode. A diff panel opens beside the conversation and shows your uncommitted changes, meaning edits to your files that haven't been committed yet, as Claude makes its edits. The conversation stays on screen next to the panel, so both are visible together. Anthropic's changelog describes `/diff` as a toggle and ties the panel to fullscreen mode, so be in that mode when you use it. The changelog's illustration shows the panel listing a file named `refunds.js` with one added line.